**Q: What's allowed behind a Claude Enterprise MCP tunnel? I'm drawing up the route list for our Docker Compose install.**

Two kinds of server can be on the list. The first is MCP servers that require OAuth. An MCP server without OAuth shouldn't get a route, and neither should other internal services.

The second is the authorization server for those MCP servers, if sign-in needs it. It needs its own route for OAuth sign-in through the tunnel in either of these cases:

- It's inside your network.
- Its source-IP allowlist blocks Anthropic.

Check the second case even for an authorization server that sits outside your network.